**I've written plenty of HTTP clients. Any real reason to use the SDK to read Managed Agents events instead of my own loop?**

Yes: timeouts and retries. In the Python SDK, `client.beta.sessions.events.stream()` and `client.beta.sessions.events.list()` handle both sensibly, which is why they are the preferred way to receive Claude Managed Agents events. The first reads the live Server-Sent Events stream, and the second fetches the paginated list.

A homemade loop has to solve these problems itself, and there is a trap. Timeouts in `requests` and `httpx` reset whenever a byte arrives, so a trickling response can block a call indefinitely unless you add your own wall-clock deadline.